Classifiers run automatically whenever you use Claude's computer use tool. They scan what the tool returns, screenshots for example, and flag potential prompt injections, which are commands planted in content like webpages or images. After a detection they steer the model to check that the instruction really came from you before it acts. Other precautions remain important alongside them: an isolated low-privilege environment, withholding sensitive data, a domain allowlist and human confirmation of consequential steps.